A property management firm has a main Claude organization with separate workspaces for leasing and maintenance, plus a second organization left over from an acquisition. Its tenant-request agent uses keys from several of these places inside a restricted sandbox, and the developer assumes that they all count as the firm's own.

Claude Managed Agents (beta) draws the line differently for Claude API calls from cloud sandboxes with `limited` networking. "The session's organization" is the organization that runs the session, including all of its workspaces. "Another organization" is any other Claude organization, even a second one that the same company owns.

With the session running in the main organization, both the leasing and maintenance keys belong to the session's organization. The acquired organization's key counts as another organization's, so a call such as reading a session fails with it. The developer moves such calls out of the sandbox.